**Two different scores for the same benchmark**

While choosing a Claude model for a tool that drafts business reports, a consultant-turned-developer finds that Anthropic's GDPval number differs from one published elsewhere. He suspects a typo and is unsure which figure to put in his slides.

GDPval (OpenAI, 2025) is a benchmark of knowledge-work deliverables graded against task rubrics, which are scoring criteria for each task. For its Claude Platform cost and intelligence guide, Anthropic ran 210 tasks of the released gold set, with one attempt per task, on August 2, 2026. A Claude model did the grading, so Anthropic's absolute scores may differ from published results.

His slides should state the grader, the 210 tasks and the single attempt beside Anthropic's figure, and keep it separate from published scores. For the model decision itself, he should grade sample reports from his own product against rubrics he writes.